Helper types in a top-level-statement program belong at the bottom of `Program.cs`. For a Claude API program written with the Anthropic C# SDK, the client and request code come first, and any `record`, `class` or `struct` follows the final statement:

```csharp
using System;
using Anthropic;

var client = new AnthropicClient();
Console.WriteLine(new City("Paris"));

record City(string Name);
```

Placing that record above `var client = new AnthropicClient()` would stop the build. The compiler reports the mistake as CS8803: top-level statements must precede type declarations.